**I changed only the URL of an organization webhook endpoint. Did that encrypt anything with our customer-managed key?**

Yes, provided your default workspace uses a customer-managed encryption key. With organization webhooks (beta on the Claude API), any update to an endpoint encrypts its `name` and `description` with your key, even when the update changes a different field such as `url`. Creating an endpoint encrypts those two values as well.

The signing secret follows a separate rule. Two requests put it under your key: creating the endpoint, or replacing the secret with `POST /v1/organizations/webhooks/{webhook_endpoint_id}/regenerate_signing_secret`. Your URL change therefore covered the name and description but left the secret as it was. The `url` field itself is never encrypted with your key.